GPU workstations, an on-premises Slurm cluster, or a Kubernetes cluster with GPU nodes in the organisation's own tenant: these are the compute choices an organisation picks from when describing its binder design setup in a declared use case. On that self-controlled hardware, GPU steps run as batch jobs during interactive Claude Code sessions. In those sessions, named staff (protein engineers, computational biologists, structural biologists) have the program's model drive open-source software for protein design and structure prediction. This description comes from the Binder Gauntlet template statement in Anthropic's anthropics/life-sciences repository.